An agent told to "Build a DCF model for Costco in .xlsx" through an outcome's `description` already has its task and begins on receipt. On Claude Managed Agents (beta), adding a `user.message` to get it moving is a mistake once `user.define_outcome` (the event holding the task and rubric) has been sent. The single exception is general wording, for instance "fixes the reported bug", where a `user.message` must provide the bug report.